A graduate student who also works part-time as a programmer is ready to give away a plotting utility she wrote. She has added the license notices and asks whether anyone besides her needs to sign anything.

The appendix to the GNU General Public License version 3 (GPLv3), titled "How to Apply These Terms to Your New Programs," has advice for her position. It says a developer should also get their employer (if they work as a programmer) or school, if any, to sign a "copyright disclaimer" for the program, if necessary. She has both an employer and a school to consider, and the advice is conditional on the disclaimer being necessary. For more information the appendix points to https://www.gnu.org/licenses/. The text is reproduced in THIRD_PARTY_NOTICES.md in Anthropic's anthropics/skills GitHub repository, which includes GPLv3 for FFmpeg 7.0.2.